**`CLAUDE_CODE_AUTO_MODE_MODEL` and a persistent "temporarily unavailable" message**

`CLAUDE_CODE_AUTO_MODE_MODEL` is the variable in which you set the model that Claude Code's auto mode uses as its classifier. It deserves a look when the "temporarily unavailable" message returns on every retry and names the model you set there. Check that the API or cloud provider your session runs on serves that model ID. If it doesn't, you have two fixes: set the variable to a model ID that is served, or unset the variable to use the default classifier model.